A dormant meeting-minutes tool gets switched back on for a town council, and not one call succeeds. The developer shortens the prompt, strips options and retries, with no change. The tool calls Claude Sonnet 4.5 on an Anthropic-operated platform. A friend insists that his product, which runs on a partner's platform, has a different timeline for the same model.

Both observations fit how model retirement works. All Claude API requests to a retired model fail, so editing the prompt can't help, and Claude Sonnet 4.5 is retired on Anthropic-operated platforms. Partner-operated platforms set their own retirement schedules, so status has to be checked per platform.

The developer looks up the recommended replacement in the deprecation history on Anthropic's Model deprecations page and changes the model. That replacement doesn't accept a prefill (an `assistant` message last in `messages`), so any such message has to go.